The person who manages a fund's market-data feeds gets a request to connect two of them to a new research agent. She wants to know which part of the agent will use them, and whether it can change anything on the other end.

In the Earnings Reviewer managed-agent template, part of Anthropic's `anthropics/financial-services` repository, the FactSet and Daloopa connectors sit with one tier: `model-updater`/Orchestrator. Both connectors are read-only. This tier has the `Read`, `Grep`, `Glob` and `Agent` tools, and its list includes neither `Write` nor `Edit`. It does not touch untrusted documents, which in this template means earnings transcripts and press releases; those go only to the `transcript-reader` tier. The other two tiers, `transcript-reader` and `note-writer`, have no connectors at all.